A handler that skips the primary owner during a batch of Claude Enterprise sign-outs needs the precise reason for each failure. The Admin API's beta `POST /v1/organizations/users/{user_id}/sign_out` answers errors in the standard Claude API shape: a top-level `type` of `"error"`, a `request_id`, and an `error` object with `type` and `message`. For the primary owner, that object looks like this:

```json
{
  "type": "invalid_request_error",
  "message": "...",
  "details": {
    "error_code": "cannot_sign_out_primary_owner"
  }
}
```

The value to branch on is therefore the one at `error.details.error_code`.